**Every batch entry falls through to `else`**

*My `case` over Claude API Message Batch results in Ruby never hits a named branch, not once. What gives?*

```ruby
case entry.result.type
when "succeeded" then save(entry)
when "errored" then log(entry)
else skip(entry)
end
```

Your `when` clauses hold Strings, and the Claude Ruby SDK gives a result's `type` as a Symbol. A String never matches a Symbol, so everything lands in `else`. Change the branches:

```ruby
case entry.result.type
when :succeeded then save(entry)
when :errored then log(entry)
else skip(entry) # :canceled or :expired
end
```

Look for the same mistake wherever you check progress. A batch's `processing_status` is also a Symbol, so test it against `:ended`; a comparison with `"ended"` never matches.